Samir coordinates events for a concert venue. His mail automation quietly stars messages from touring managers, but he often misses them for hours because nothing tells him that one has arrived.

If the automation is built on the Claude Agent SDK email-agent demo (anthropics/claude-agent-sdk-demos), a listener can send a notification. Listeners are TypeScript files that respond to email events, and each receives a `ListenerContext` that includes this method:

```typescript
notify(message: string, options?: NotifyOptions): Promise<void>
```

The message is a required string, the `NotifyOptions` argument is optional, and the method returns `Promise<void>`. A listener for Samir can star the email and then announce it, leaving the options out:

```typescript
export async function handler(email: Email, context: ListenerContext) {
  await context.starEmail(email.messageId);
  await context.notify(`New message from ${email.from}: ${email.subject}`);
}
```

His developer would wrap those two calls in a check that picks out the touring managers.